**Q: I'm already logged in with my claude.ai account, so why does Claude Code keep telling me `Not signed in to the Cloud gateway — run /login.`? A login is a login, right?**

Not on this machine. Your managed settings (the settings your administrator deploys to the device) contain `forceLoginMethod: "gateway"` or a `forceLoginGatewayUrl`, which makes a sign-in to your organization's Claude apps gateway mandatory. A claude.ai login left over from before doesn't count toward that requirement, so your session has no gateway sign-in and its requests fail with this message. Run `/login` in Claude Code and finish the gateway sign-in.